An IT consultant advises three clients who each want to pull their Claude chats and activity into their own systems by code. One is a retailer on the Enterprise plan, one is a software startup that is a Claude Platform customer, and one is a public agency running on Claude for Government. She wonders whether one approach covers all three.

The Claude Compliance API, which lets an organization programmatically retrieve activity feed events, chat data, and file content, serves the first two. It is available to Enterprise plan organizations, so the retailer qualifies, and to Claude Platform customers in Claude chats, which covers the startup. The agency is different. Organizations on Anthropic's dedicated government deployments, Claude for Government among them, use a separate Compliance API, so she should plan that client's work around the separate API.